Next week a physiotherapist with a startup idea begins interviewing clinic owners. All his research so far agrees with him, and he suspects he will hear only what he wants to hear.

Anthropic's Founder's Playbook tells founders to ask Claude to argue against their idea before customer discovery, meaning conversations with potential users. Claude should look for disconfirming evidence that refutes the hypothesis. The guide says this can surface negative market signals, failed competitors, customer behavior patterns, and structural obstacles that a supportive synthesis would have quietly deprioritized.

The purpose is to arrive at the interviews with assumptions already tested against the strongest available counterarguments, so the conversations are open-ended and not a search for confirmation. The guide adds that using Claude as a structured devil's advocate is a core use case at every stage of the AI startup life cycle.